**I've maintained internal playbooks before and they go stale fast. My understanding is that Notion's Claude agents update a lot of their own skills as work finishes. Correct?**

Correct, according to Notion product manager Eric Liu, who told Anthropic that a lot of these skills are "basically auto-maintained." Skills, in his description, cover how an agent does something. The update comes once there's a merged pull request or a completed task: Claude identifies the lessons the agent can learn and feeds them back into the skills as updates. Liu said "a lot of" the skills work this way, which is not a claim about all of them. The agents run in Notion's External Agents feature, built on Claude Managed Agents.